A paraprofessional helping to format science worksheets notices that the first task has a structured observation sheet and the third has none. He starts to add a friendly note telling students they are on their own now. Rule R6 of the science reference in Anthropic's `k12-lesson-differentiation` skill, titled "Invisible modifications," rules that note out for the worksheets Claude writes: "Do not announce scaffold removals to students."

If a structured observation sheet is used in Task 1 but not Task 3, its absence is silent. There is no label, aside or comment, such as "(No template this time)" or "Try it without the frame." The scaffold, meaning the printed support, simply does not appear, so that students encounter the task on its own terms. Following the same rule, the paraprofessional leaves Task 3 without any remark about the missing sheet.